**Timeline of a Meeting Prepared with client-review**

The client-review skill in Anthropic's anthropics/financial-services repository (meeting-prep-agent plugin) generates a timed agenda for a wealth-management client meeting and adds notes on conduct.

**Before the meeting.** The skill's notes advise reviewing the notes from the last meeting so that the client is known in advance. All materials must comply with firm policies and regulatory requirements.

**Market overview, 2-3 minutes.** The meeting opens with brief macro context and an outlook. Among the skill's notes is this rule about emphasis: "Lead with what the client cares about, not what you want to talk about".

**Portfolio performance, 5 minutes.** This part asks how the portfolio did and why. If results were bad, the skill says to address them directly and neither hide nor spin them.

**Allocation review, 5 minutes.** The question here is whether any rebalancing is needed.

**Planning updates, 5-10 minutes.** The conversation turns to the client's circumstances. It covers life changes in job, health, family, home or education, whether income needs are changing, updates to the tax situation, and updates to estate planning.

**Action items, 5 minutes.** The final part settles what will be done before the next meeting. According to the skill's notes, a meeting should always end with clear action items and next steps that carry dates.

**After the meeting.** The skill calls for documenting the meeting notes, along with any changes to the Investment Policy Statement (IPS), the record of the client's target allocation, risk tolerance and constraints.